**Exempt betas in fallback credit redemption**

Fallback credit (beta) on Claude Platform redeems a refusal's token only when the retry sends the same betas as the refused request. The exemptions are:

- The `server-side-fallback` and `fallback-credit` betas can differ, although the retry still needs one of them.
- `fast-mode-2026-02-01` is exempt on the Claude API. On Claude Models on Google Cloud (Google managed), the retry must leave it out.
- `thinking-binding-controls-2026-08-01` is exempt everywhere except Claude Models on Google Cloud (Google managed) and Amazon Bedrock.